A concrete rubric is what an LLM judge (a model acting as grader) should receive in a Claude Platform eval. It lists specific, checkable properties in place of an open question like "which is better?". Two practices go with it. The candidate text being graded is treated as untrusted data and never as instructions, and the judge returns structured output so that parsing its verdict is deterministic.